**Before I touch any keys, what should be switched on in the Google Cloud project we'll use for Claude CMEK?**

Three things need to be in place for a customer-managed encryption key (CMEK) on Google Cloud KMS:

- The Cloud KMS API must be turned on.
- The person doing the setup needs `roles/cloudkms.admin` or equivalent, enough to create key rings and keys and to set IAM policy on them.
- Cloud KMS Data Access audit logs, both Data Read and Data Write, must be on so that Cloud Logging records Anthropic's use of your key.

Check the audit logs explicitly, because they are off by default.